Concertgoers using a live music assistant see a blank screen while it checks tour dates online. The developer, working in Python with `claude-opus-5-6` on the Messages API, wants to draw each stage of the lookup separately and needs to know what arrives.

When Claude calls the web search tool directly, the response `content` holds these blocks in sequence:

1. An optional `text` block in which Claude announces the search.
2. A `server_tool_use` block with an `id` such as `srvtoolu_01WYG3ziw53XMcoyKL4XcZmE`, `"name": "web_search"`, and the `query` inside `input`.
3. A `web_search_tool_result` block. Its `tool_use_id` equals that `id`, and its `content` lists `web_search_result` items.
4. `text` blocks with the answer, where cited passages carry a `citations` array.

```python
client = anthropic.Anthropic()
response = client.messages.create(
    model="claude-opus-5-6",
    max_tokens=4096,
    messages=[{"role": "user", "content": "Which jazz festivals are on this month?"}],
    tools=[{"type": "web_search_20250305", "name": "web_search", "max_uses": 5}],
)
for block in response.content:
    print(block.type)
```

Searches run through dynamic filtering, where Claude's code filters results first, add code execution result blocks.